Searching a Go or C# codebase for `budget_tokens` can miss the manual thinking budgets in its Claude API calls, because those Anthropic SDKs capitalize each word: the budget is `BudgetTokens`, the output cap is `MaxTokens`, the depth control is `OutputConfig.Effort`, and the mode setting is `Thinking`. Java and PHP projects begin the names in lowercase, giving `maxTokens`, `budgetTokens` and `outputConfig.effort`. Under any spelling, the budget field draws a 400 error on Claude 4.7 and later models.